**A `Stop` prompt hook that checks task completion**

`Stop` is a per-turn hook event in Claude Code, and it supports prompt hooks, which hand a decision to an LLM. The configuration below registers one that asks the LLM whether all tasks are complete before Claude is allowed to finish. `$ARGUMENTS` stands in for the hook input JSON.

```json
{
  "hooks": {
    "Stop": [
      {
        "hooks": [
          {
            "type": "prompt",
            "prompt": "Evaluate if Claude should stop: $ARGUMENTS. Check if all tasks are complete."
          }
        ]
      }
    ]
  }
}
```